A Console Admin API key (prefix `sk-ant-admin01-`) reads Compliance API activity for a linked Claude Console organization with Enterprise Frontier Safeguards (EFS), and it should be created after the organization accepts the EFS and Enterprise Data Controls terms. A linked organization is a workload organization under a Claude Enterprise parent. The new key is restricted to its own organization and can't read others under the same parent. Keys that predate the acceptance can fail with "Insufficient scope: Activity Feed" or "Key not restricted to the organization".